`label_name` comes from the uploaded file rather than from Microsoft Purview. On a sensitivity label entry in the Compliance API (beta, Claude Enterprise), it is optional and holds the name stored in the file, which can differ from the label's display name in Purview. Files uploaded before December 9, 2026, have no `label_name`, and some newer files don't store one. To match each `label_id`, the label's GUID, to its display name, list your labels in Microsoft Purview.